The discover-brand agent in the Brand Voice plugin executes a four-phase discovery algorithm autonomously. The phases, in order:

1. **Broad Discovery** runs parallel searches across platforms.
2. **Source Triage** categorizes and ranks sources.
3. **Deep Fetch** retrieves and extracts from top sources.
4. **Discovery Report** delivers structured output with open questions.